Walden Yan, co-founder and CPO of Cognition, has a line about the game Minecraft that CEO Scott Wu repeated in their Q&A with Anthropic, saying he has always loved it. As Wu put it, "for so long we've all been living in survival mode of Minecraft, and pretty soon we're going to be in creative mode." Wu went on to say that it really feels like living in "the golden age of software engineering." Cognition is the company behind the AI software engineer Devin.